Removing a final newline from an old message is safe on Claude Fable 5.2, and so is dropping a text block that holds nothing but spaces. Re-wrapping a paragraph in that same message is not safe, since it changes whitespace inside the text and invalidates the `thinking` blocks that follow. These outcomes come from the Claude API's preserved-thinking check, which ignores whitespace at a text block's start or end and whitespace-only blocks, but counts interior whitespace as a difference.